**Faster Claude Code worktrees in a large monorepo**

Every git worktree that Claude Code creates gets the repository's full tree unless you narrow it. In a big monorepo it is quicker to write only the needed directories and the root-level files, and Claude Code can do that using git sparse-checkout. The narrowing covers worktrees from background sessions, isolated subagents, `EnterWorktree`, and `--worktree`. Name the directories, relative to the repository root and including `.claude` for the project's settings and rules, in `worktree.sparsePaths`:

```json
{
  "worktree": {
    "sparsePaths": [".claude", "packages/my-app", "shared/utils"]
  }
}
```